**Platforms that offer Resumable Messages**

Resumable Messages, which lets one Claude assistant turn continue over several requests, is available in beta on each of these platforms:

- Claude API
- Amazon Bedrock (not in AWS GovCloud)
- Amazon Bedrock (bedrock-runtime), through InvokeModel only and not in AWS GovCloud
- Claude Platform on AWS
- Claude Models on Google Cloud (Anthropic managed)
- Claude Models on Google Cloud (Google managed)
- Microsoft Foundry